The method `client.Messages.New` of the Anthropic Go SDK accepts two arguments in a fixed order. A context comes first, and the Claude API quickstart supplies `context.Background()`. An `anthropic.MessageNewParams` struct comes second, with its `Model`, `MaxTokens` and `Messages` fields filled in. The method returns a message together with an error, and the quickstart calls `log.Fatal(err)` on a non-nil error before touching the message.

```go
client := anthropic.NewClient()

message, err := client.Messages.New(context.Background(), anthropic.MessageNewParams{
	Model:     anthropic.ModelClaudeOpus5_6,
	MaxTokens: 1000,
	Messages: []anthropic.MessageParam{
		anthropic.NewUserMessage(anthropic.NewTextBlock("Explain how tides work.")),
	},
})
if err != nil {
	log.Fatal(err)
}
```